The value that marks a Claude API request as made for a particular customer of a platform carries none of the details that the platform's organization supplied about that customer. Anthropic issues this value, an opaque ID, at the time the organization creates the record for that end customer. The record is called a user profile, and the value is the user profile's ID.